Help desk technician Marcus has three tickets that all say "it wants me to sign in again", and he needs to sort them by where the text came from. In Claude Code, the exact wording and location decide the category.

The first user sees `Sign in again to continue` on a card in the Code tab. The second sees `Sign in again to use Claude Code` in a banner in the Code tab. Both are wrapper and IDE errors, meaning the program that launches Claude Code prints them, not Claude Code itself.

The third ticket quotes `Authentication required · Sign in again to continue`. Despite the matching ending, that one is classed as a Claude Code authentication error. Marcus files the card and the banner under wrapper and IDE errors, and the message with the `Authentication required` prefix under authentication.